**Could anyone use AirOps' Claude-based agent product when Anthropic published its case study on the company?**

Not yet. Anthropic's customer case study on AirOps, a company that helps marketing teams understand and improve how their brands show up in AI search, described the agent runtime as being in alpha. General availability was planned for May 2026. The alpha customers it named included Ramp, Carta, Klaviyo, LegalZoom, Xero, Vanta, and AssemblyAI. The runtime is built on Claude and the Claude Agent SDK, a collection of tools for building agents on top of Claude Code, and it marked AirOps' shift from a workflow tool to agents. May 2026 was a planned date, so the case study does not confirm that the release happened then.